**Unrecognized key in a Claude Code `marketplace.json`: does the validator notice?**

It does. `claude plugin validate` reports unknown fields as warnings. That applies in two places in `marketplace.json`, the file that lists a Claude Code marketplace's plugins: the top level of the file, where `name`, `owner` and `plugins` sit, and each plugin entry, meaning each object in the `plugins` array.

To see the warnings, point the command at the marketplace directory from your shell:

```bash
claude plugin validate ./my-marketplace
```

Read the warnings whenever you add an entry. Most plugin entries use `name`, `source` and `description`, so if a warning names a field you intended to be one of those, compare the spelling.